**Worked example: reading tokens and cost from one Claude Code API request event**

Claude Code's OpenTelemetry export logs `claude_code.api_request` (`event.name` is `"api_request"`) for API responses. Suppose a backend receives an event from Claude Code v2.1.349 with these illustrative values:

| Attribute | Value |
|---|---|
| `model` | claude-sonnet-5 |
| `duration_ms` | 6200 |
| `input_tokens` | 300 |
| `cache_read_tokens` | 40000 |
| `cache_creation_tokens` | 2000 |
| `cache_creation_5m_tokens` | 0 |
| `cache_creation_1h_tokens` | 0 |
| `output_tokens` | 150 |
| `cost_usd_micros` | 25000 |
| `request_status` | cancelled |

**Input.** The figure of 300 is small because `input_tokens` leaves out anything read from or written to the prompt cache. The 40,000 tokens read and the 2,000 written are counted only in their own attributes.

**Cache lifetimes.** The five-minute and one-hour attributes, available from v2.1.300, report how many tokens were written with each cache lifetime. Two zeros beside 2,000 created tokens are no contradiction: both are `0` when the API response doesn't report the split.

**Output.** `request_status`, which requires v2.1.349 or later, is `"cancelled"` here, meaning Claude Code stopped reading the response. The value `"failed"` would mean the response stream broke, and in other cases the attribute is absent. Under either value `output_tokens` can be an estimate, so 150 may not be exact.

**Cost.** `cost_usd_micros` is an integer in millionths of a US dollar, so 25000 equals $0.025. The event also gives the cost in dollars as `cost_usd`. Both are estimates.

To identify the request, the event supplies `request_id` and, when present, `client_request_id`, a client-generated UUID sent in the `x-client-request-id` header.